"Agentic verification" is Mid-Ohio Food Collective's name for a planned use of the Claude Developer Platform in which Claude confirms pantry hours directly with agencies. The goal is that a family is never sent to a closed door. Anthropic's case study of the Ohio food bank listed it as the next step after the FreshTrak mobile app, the Food Collective's app for finding and reserving pantry visits, and not as a feature that had already shipped.